Whether you run Claude Managed Agents on Claude Platform on AWS or on the Claude API, inspecting sessions is a beta capability regardless of model, and the beta header `managed-agents-2026-04-01` is required. Nothing has to be switched on separately, as the feature is always on for Managed Agents. This Claude Console feature for examining a session's activity is called the session viewer.